`agent.thread_message_received` is the event in which a Claude Managed Agents (beta) client can read the first input that a dynamic workflow gave one of its threads. A thread is a context-isolated event stream for a single agent in the session, and a dynamic workflow is the agent-written plan that a workflow run follows. The event is found on that thread's own stream, so each thread's stream is read to see its opening input.